An `enforcement_status` of `unrestricted` is no guarantee that a request will be served. On a Claude Platform user profile it says only that no open restriction or ban is shown, and Anthropic can still refuse a request carrying the profile's ID for a reason that the enforcement fields don't display. To ask Anthropic about such a refusal, supply the request ID together with the user profile's ID.